**Header-only mode for the preserved-thinking controls**

Header-only, or record-only, use means sending the Claude API's preserved-thinking request header while the field that takes `drop_block` or `error` stays unset. On models such as Claude Fable 5.1, responses then carry `thinking_mismatch_allowed` entries where replayed thinking no longer matches its history, and the model's input is unchanged. This is the safe production use before a harness is fixed. Setting the field instead enforces the check on each request carrying it, so conversations that break today lose reasoning or fail at once. Where enforcement is the default, as on Claude Fable 5.2, the header alone still gets a 400.